**Q: With a plain messages array I just omit a bad reply. How does that translate to Claude message threads?**

Omitting it on your side isn't enough, because the failed response can remain in the thread. When a structured outputs response on a message thread ends with `schema_enforcement_failed`, a stop reason that models later than Claude 5.5 can return for output that doesn't match the schema, start a new thread that excludes the response and resend in a new create request. Streaming clients need one more branch. If the thread's stream has already sent part of a strict tool call, the stream ends with an `error` event. Server tools might have run already and can run again on the resend.